**Q: I'd like Claude Code to keep its plan files in a place I pick. Is that location hard-coded?**

It is not hard-coded. The setting you are looking for is `plansDirectory`, which customizes where plan files are stored. Claude Code added it in version 2.1.9, released January 16, 2026.

Note that `plansDirectory` is a setting, so you configure it among your Claude Code settings, giving it the directory in which you want plan files kept. Releases earlier than 2.1.9 did not include it. If the setting appears to have no effect, run `claude --version` to confirm that your installed version is 2.1.9 or newer.